Clearing out long-deprecated surface was one part of Anthropic's Python SDK 1.0, and a whole API was among the things removed: the legacy Text Completions API. An application that still reaches that API through the Python SDK is affected by the upgrade. Anthropic labels version 1.0 a breaking release and offers a migration guide containing before-and-after snippets for every change, this removal included.